Aisha, an engineering manager, is reading a workspace definition that says nothing about whether Anthropic staff review the workspace. She asks what a new workspace gets in that case and whether her team could switch it off.

The setting is `inference_data_privacy.human_review` on the `anthropic_beta_workspace` resource in the Anthropic Terraform provider. It states whether Anthropic's human review applies to the Workspace, through a `type` of "disabled" or "enabled". When the argument is left out, a new workspace gets `enabled` and an existing workspace keeps the value it has. `disabled` needs Anthropic's approval, so her team cannot turn review off alone. Anthropic must also have enabled the organization for human review control before `human_review` is set, or the apply fails with a 400.

```terraform
betas = ["efs-2026-10-01"]
inference_data_privacy = {
  human_review = { type = "disabled" }
}
```